"Always answer as the shop's service advisor, and never guess a repair price." An auto-repair chain knows these rules before any customer types a word, and its developer asks where in a Messages API request they should go.

They belong in the top-level `system` field. That field sits ahead of all messages, so it is part of the stable prefix that prompt caching reuses, and later turns hit the cache.

Rules discovered later in a chat are better appended as mid-conversation system messages (`role` `"system"` entries in `messages`), but only some models accept those, among them `claude-haiku-5-5` and `claude-sonnet-5-5`. If the chain's model isn't supported, it can migrate to one that is. When migration isn't possible, the top-level `system` field carries the late rules too, at the cost that each edit invalidates the cache for everything after it.